**Code review: changing a running tool runner (Anthropic Python SDK)**

The pull request added compaction (history summarization, `compact-2026-09-04` beta) and mid-run tool changes (`inline-tools-2026-09-15` beta) to a `client.beta.messages.tool_runner()` loop. The review raised five points.

1. The draft set the `compaction` param on the runner. That isn't allowed, because each request in the loop would compact again. Use `runner.compact_before_next_turn()`, and remove the `compact_*` edit from `context_management`, which makes that method raise.
2. Two calls with different instructions were made on one message. The method accepts the same config as the `compaction` param of `messages.create()`, but the later call replaces the pending one, so merge the instructions.
3. A reminder was sent with `append_messages()` on every message. That raises on the compaction response, as does replacing `messages` with `set_messages_params()`, because the messages are about to be replaced. Other params may still change then.
4. The new tool was added by changing `tools` with `set_messages_params()`. Without `thread=False` the runner raises `AnthropicError`. The change also misses the prompt cache and gives the runner no new function to run: calls to tools added or taken out that way get "not found", and only a tool given back as its definition still runs.
5. The draft also appended a `tool_addition` block for the same tool. For any one tool, choose `add_tools()` / `remove_tools()` or your own `tool_addition` / `tool_removal` blocks, never both.

The revised loop follows. The runner was created with `betas=["compact-2026-09-04", "inline-tools-2026-09-15"]`, `calendar` is application code, and `find_free_slots` is a `@beta_tool` function.

```py
for message in runner:
    if calendar.just_connected():
        runner.add_tools(find_free_slots)
    if message.usage.input_tokens > 100_000:
        runner.compact_before_next_turn({"type": "summarize", "instructions": "Keep the proposed meeting times."})
```